**`mcp.CallToolResult` and `mcp.TextContent` (MCP Go SDK)**

`mcp.CallToolResult` is the type that a tool handler in the Model Context Protocol (MCP) Go SDK uses to hand back its output. Its `Content` field is a slice of `mcp.Content`, and text goes into that slice as a pointer to `mcp.TextContent`, whose `Text` field holds the string. A handler, the function that executes a tool's logic, has three return values, so a text reply passes `nil` for the second and third:

```go
return &mcp.CallToolResult{
	Content: []mcp.Content{
		&mcp.TextContent{Text: result},
	},
}, nil, nil
```